`disableDeploymentModeChooser`, labeled "Disable Claude.ai sign-in", is a boolean key of Claude Desktop on third-party (3P) deployments. It defaults to false and has existed since version 1.3834.0. When it is on, the option to sign in to Claude.ai is hidden, and users see only the configured provider at the login screen. The key is not available in the Admin Console. The newer `deploymentMode` key replaces it.